Diagnosing why conversions dropped, or why cost per acquisition (CPA) rose, is the kind of multi-step work that the Windsor.ai for Search Ads plugin for Claude gives to an agent. That agent works across three platforms: Google Ads, Microsoft Ads (Bing Ads) and Yahoo! JAPAN Ads. Windsor.ai ships it in the plugin under the name `search-ads-analyst`.